**Per-group permission policies for two Box entries in Claude Desktop**

Per-group permission policies decide which Box entry each user gets when Claude Desktop on third-party inference has separate `Box-Windows` and `Box-macOS` managed MCP server entries. The policy for the group of Windows users selects `Box-Windows`, and the policy for the group of Mac users selects `Box-macOS`. Each policy also selects the other servers its group needs. Every user belongs in the group for their operating system, since a user in neither group, or in both, gets both entries.